**`--permission-mode auto` in anthropics/claude-code workflows**

`--permission-mode auto` is the Claude Code option that every workflow step running the Claude Code action passes in `claude_args` in the anthropics/claude-code repository. The rule covers two kinds of step: one that has

```yaml
uses: anthropics/claude-code-action
```

and one that runs a local action with a `claude_args` input. Alongside this requirement, the repository's `CLAUDE.md` tells coding agents to allow only the tools the job needs and to keep any `--disallowedTools` list that a step already has.